**We raised effort to `max` on Claude Opus 5 and our Go requests, which have thinking turned off, began failing with a 400. Nothing else changed. Why?**

Those two settings conflict on Claude Opus 5. The Anthropic Go SDK disables thinking with this union:

```go
// inside anthropic.MessageNewParams:
Thinking: anthropic.ThinkingConfigParamUnion{OfDisabled: &anthropic.ThinkingConfigDisabledParam{}},
```

Claude Opus 5 accepts it only when effort is `high` or lower. Combining it with `xhigh` or `max` returns a 400 error. Either bring effort back to `high` or below, or remove the disabled setting, in which case Claude Opus 5 runs adaptive thinking by default.

Watch for this when upgrading too. Claude Opus 5.6, Claude Sonnet 5.6 and Claude Opus 5.5 return a 400 for `OfDisabled` at every effort level; on those models you lower `Effort` instead.